# Code review: a GitHub Actions job that publishes to the MCP Registry

A pull request adds a workflow that publishes an npm-based MCP server to the MCP Registry (currently in preview) using OIDC authentication. These are the reviewer's comments.

**Submitted job header:**

```yaml
jobs:
  publish:
    runs-on: ubuntu-latest
    permissions:
      contents: read
```

**Comment 1, blocking.** This job logs in with OIDC, yet `id-token: write` is missing, and OIDC authentication requires it. A missing `id-token: write` is the first thing to check if a run reports "Authentication failed". For a workflow that logs in with a token or key instead, that same error means reviewing the secrets. Please use:

```yaml
    permissions:
      id-token: write # Required for OIDC authentication
      contents: read
```

**Comment 2, approved.** The step order follows the example workflow for npm servers. On a version tag, it tests, then builds, then publishes to npm, and only afterwards publishes the server to the MCP Registry:

```yaml
      - name: Run tests
        run: npm run test --if-present

      - name: Build package
        run: npm run build --if-present

      - name: Publish package to npm
        run: npm publish
        env:
          NODE_AUTH_TOKEN: ${{ secrets.NPM_TOKEN }}
```

The last step runs `./mcp-publisher publish`, where `mcp-publisher` is the registry's publishing tool.

**Comment 3, for the release notes of this repository.** Add a line for whoever handles failures. If the registry answers "Package validation failed", they should verify that the package was successfully published to its package registry (npm here, PyPI for other servers) and that it includes the necessary verification information.